An operations analyst at a logistics broker already has a script that sends email from a Zoom mailbox. Now he wonders what else the script could do: place items in the mailbox, prepare unsent messages, organize mail, and confirm which address it is signed in as.

The Zoom Mail reference in the partner-built Zoom plugin for Claude, in Anthropic's knowledge-work-plugins repository, lists four key Zoom Mail REST API endpoints besides sending. POST `/emails/mailboxes/{email}/messages` creates or adds a message to a mailbox. POST `/emails/mailboxes/{email}/drafts` creates a draft. POST `/emails/mailboxes/{email}/labels` creates a label. GET `/emails/mailboxes/me/profile` gets the mailbox profile, and its response includes an `email` field.

To confirm the address, he can use the reference's profile example:

```javascript
const profile = await fetch(
  'https://api.zoom.us/v2/emails/mailboxes/me/profile',
  {
    headers: { 'Authorization': `Bearer ${accessToken}` }
  }
).then(r => r.json());

console.log('Email:', profile.email);
```